One script from a city library's cataloguing agent makes several tool calls: some run commands, and one uses the library's own tool to withdraw books from circulation. The developer wonders whether an approval covers the whole script, and who stops the withdrawal until a librarian agrees.

In Claude Managed Agents (beta, header `managed-agents-2026-04-01`), async tools let the agent call tools from scripts, and permission policies apply to each call that a script makes. A call that needs confirmation doesn't start until the application allows it, and allowing one call says nothing about the others.

The withdrawal tool is a custom tool, so the holding falls to the library's client: it keeps the call back and runs it only after the librarian allows it. During that wait, the agent, its other scripts and the script's other calls can continue, although the server can delay a call.